Numbers like `[640, 360]` keep showing up in the logs of an agent, built on `claude-opus-5-6`, that prices lots in an auction house's desktop catalog. The developer can't tell whether they refer to the physical monitor or whether the SDK has already adjusted them.

With the computer toolset, a beta feature of the Anthropic Python and TypeScript SDKs, each point is a pixel position in the screenshots that the developer's own driver returned. The driver is the `BetaAbstractComputerToolset20260801` subclass that operates the desktop. The rule covers every `coordinate`, every `start_coordinate`, and both corners of a `zoom` `region`. The SDK does no scaling: the driver's methods receive the points exactly as Claude sent them. A driver whose screenshots are a different size from the display therefore has to do the conversion itself.